A team adding a Claude API check to its CI pipeline must decide how the job will authenticate. One member already has a working `curl` command that borrows a bearer token from the `ant` CLI, obtained after running `ant auth login`. Copying that login-based setup into the pipeline is not the right route. Calls made from CI should rely on Workload Identity Federation instead of the credentials that `ant auth login` produces.